**What's in the Mailopoly plugin, and what host does it talk to?**

The Mailopoly plugin for Claude lists two included components in the Claude marketplace. The first is a connection that carries the same name as the plugin, Mailopoly, and it connects to `fastapi.prod.aws.mailopoly.com`. That is the host you are asking about. The second component is called `connect-mailopoly`, and it handles signing in to Mailopoly so that the email tools work. If you are reviewing the plugin before adding it to Claude, those two items make up its "What's included" list: one connection to the Mailopoly host and one sign-in component.